A college student has drawn a cartoon-style illustration with a line from a favorite song underneath. He wants to put it on shirts and sell it on Etsy, and he is unsure whether the drawing or the line borrows from something that belongs to someone else.

The `check-design-rights` skill covers this question. It is one of five skills in the Print on Demand Listings for Etsy plugin in the Claude marketplace. The skill checks a print on demand design or quote for brands, characters, song lyrics, teams and famous people, and the check takes place before the item is listed on Etsy. It is meant for when a seller asks whether they can sell a design, a quote or fan art. The student's shirt has both a design and a quote, and song lyrics and characters are among the things checked.